Sharing tools for a Kuliko study library connected to Claude fall into three sets. Share groups themselves are covered by `create_share_group`, `get_share_group` and `list_share_groups`. Membership changes go through `add_share_group_member` and `remove_share_group_member`. Shares are listed with `list_outgoing_shares` and withdrawn with `revoke_share`. All seven tools belong to the Kuliko AI plugin in the Claude marketplace.